The `oauth_scope` field of a Workload Identity Federation (WIF) federation rule determines whether the Claude Admin API can manage that rule. OAuth-authenticated callers may create or modify a rule only when the value is `workspace:developer` or `workspace:inference`. Every other value, with `org:admin` and `workspace:manage_tunnels` as examples, has to be handled in the Claude Console, both for creation and for later changes.